A home-made wrapper in a tax-tips chatbot adds an HTTP header to every request in order to enable a Claude beta. The requests go to Amazon Bedrock's `bedrock-runtime` endpoint, and the developer can't work out why the header isn't picked up.

On this endpoint, the Anthropic SDK and the `ant` CLI both call Bedrock's InvokeModel API, and InvokeModel does not read betas from a header. It looks for beta names in an `anthropic_beta` array inside the request body.

The wrapper can go, because the Anthropic Python SDK places the names in the body when they are passed as `betas` to `client.beta.messages.create`. Here the beta is compaction on demand, which summarizes a conversation:

```python
response = client.beta.messages.create(
    model="global.anthropic.claude-opus-4-6-v1",
    max_tokens=16000,
    betas=["compact-2026-09-04"],
    messages=conversation,
    compaction={"type": "summarize"},
)
```

`client` is an `AnthropicBedrock` instance, from the SDK version that `pip install -U "anthropic[bedrock]<2"` installs.